**Save**, a checkbox and **Confirm** stand between selecting a customer-managed encryption key (CMEK) and attaching it to a workspace on Claude Platform on AWS. In the Claude Console you click **Save**, tick the box stating that you have read the CMEK documentation, and click **Confirm**. The result can't be undone. The Console responds with **Workspace settings updated.**, and once the AWS KMS key takes effect, CloudTrail records the calls to it.